**A pairing session: turning a Managed Agents log dump into an interactive Java client**

*Junior:* My program polls a Managed Agents session. It prints each past event's type and then the event, like this.

```java
for (var event : client.beta().sessions().events().list(session.id()).autoPager()) {
    System.out.println(event.type() + ": " + event);
}
```

I want it to join a running session and follow along. Can I start a stream after this loop?

*Senior:* Put the stream ahead of it. Call `streamStreaming(session.id())` in a try-with-resources header, run your `list` loop inside the block, and iterate the stream last. The stream buffers while you read history. Collect event ids during the listing and skip any that reappear live. Looping over the stream directly needs Java SDK 3.3.0 or newer.

*Junior:* How do I show only what the agent writes?

*Senior:* Test `event.isAgentMessage()`. The blocks are in `content()`, and a block's `text()` is an optional text block.

```java
if (event.isAgentMessage()) {
    event.asAgentMessage().content().forEach(block ->
        block.text().ifPresent(textBlock -> System.out.print(textBlock.text())));
}
```

*Junior:* Sometimes the session goes idle with `requires_action`. Do I answer the waiting tool calls at that point?

*Senior:* No, you keep streaming. Answer every paused call at its own event in the loop, whether this is the first connection or a reconnect.

*Junior:* The agent also has a custom tool that my code executes. Where does its output go?

*Senior:* Read the call event's `evaluated_permission` first, confirm an `ask` before running, and never run or answer a `deny`. Then build a `BetaManagedAgentsUserCustomToolResultEventParams`, add it with `EventSendParams.builder().addEvent(...)`, and hand the built params to `client.beta().sessions().events().send(session.id(), ...)`.